The volunteers at Joseph's food bank finish a task and then wait to be told what comes next. The AI agent that helps with the team's work does the same. Asked what the organization is aiming for this year, three coordinators give three different answers, because the goal exists only in Joseph's head.

Claude Academy's course "Building Effective Human-Agent Teams" calls the missing piece a north star, a clear goal for the team. A human-agent team needs one that is written and that everyone can point to. Without a clear goal, neither people nor agents can be proactive about what's needed next.

Joseph's fix is to write the goal down where volunteers and agents alike can refer to it. The course treats this as both a principle of healthy human-agent teams and a readiness check.